Race organizers publish marathon guides as webpages or as PDF booklets, and a running app's developer has sketched a pipeline to detect the format, download the file and extract text before asking Claude about aid stations.

Adding the web fetch tool to a Messages API request replaces that pipeline with four steps on Claude Platform:

1. Claude determines from the prompt and the available URLs when to fetch.
2. The API retrieves the full text content from the URL.
3. For a PDF, the API returns base64-encoded data and processes it like a directly attached PDF document.
4. Claude analyzes the content and responds, with optional citations.

The app sends the runner's question with the link and includes `{"type": "web_fetch_20260318", "name": "web_fetch"}` in `tools`. Race sites that are dynamically rendered with JavaScript are currently unsupported.